A multinational manufacturer has an announcements channel shared among several Slack workspaces in its Enterprise Grid, and the communications team doesn't want Claude replying to posts. The developer's cleanup tool looked up one workspace, saw that Claude was off, and marked the channel as safe to clear.

That mark is unreliable. With the Claude Tag API, in beta for Claude Enterprise organizations only, the usual safeguard before a channel removal is to call List Slack Workspaces with `include_inherited` set to `true` and read the workspace's `enabled` setting. For a channel shared across an Enterprise Grid, that check isn't enough. If Claude must stay off, the developer keeps the channel in Claude Tag and limits Claude in it, following the Claude Tag admin guidance on limiting Claude in a channel shared across workspaces. Such a channel's memory and other data can also remain after removal.